While writing a thin HTTP wrapper for her university lab's tooling, Ingrid needs to decide which header arguments her skill-revision lookup function should expose, and whether to mark them as required.

The Claude API's Get Skill Version endpoint, which retrieves one version of a skill with `GET /v1/skills/{skill_id}/versions/{version}`, accepts two optional headers: `anthropic-version` and `anthropic-workspace-id`. Both are strings. Ingrid can model each as an optional string argument and send it only when a value is supplied. This call to api.anthropic.com sets `anthropic-version` and leaves `anthropic-workspace-id` out:

```bash
curl https://api.anthropic.com/v1/skills/$SKILL_ID/versions/$VERSION \
    -H 'anthropic-version: 2026-10-21' \
    -H "Authorization: Bearer $ANTHROPIC_API_KEY"
```

The example request for Claude Platform on AWS sends both, adding `-H "anthropic-workspace-id: $ANTHROPIC_AWS_WORKSPACE_ID"`.